**An error that names a service the code never calls**

A warehouse tool that labels damaged-goods reports authenticates to Claude Platform on AWS with an API key. Requests return a 403 `permission_error`, and the message names `sts:TagGetWebIdentityToken`. The developer is puzzled: nothing in her code touches AWS STS, the token service, and her `aws-external-anthropic` actions are all granted.

The gateway makes that call. It contacts STS as the calling principal to get a JWT, a signed token that it forwards to Anthropic. So every principal that calls the API, with SigV4 or with an API key, needs permission for two STS actions:

- `sts:GetWebIdentityToken`
- `sts:TagGetWebIdentityToken`

If either is missing, requests fail with this 403 even when the `aws-external-anthropic` actions are allowed. The message names the denied action, which shows her what to add. She should confirm that the policy grants both, since one alone isn't enough.